Three times as many reviews per fellowship candidate is one outcome reported in an Anthropic customer case study. The figure comes from project director Soomin Syd Kim, who said her team tripled the reviews each candidate received. Anthropic attributes the gain to Claude speeding up application review at her organization, the nonprofit Brian Impact Foundation.